Running tests on an agent's behalf means knowing which file it wants tested. For a developer-defined `run_tests` tool, described as "Run the test suite", in Claude Managed Agents (beta), that need is stated as a mandatory string argument called `test_path`. In TypeScript:

```typescript
input_schema: {
  type: "object",
  properties: {
    test_path: { type: "string", description: "Path to test file" },
  },
  required: ["test_path"],
},
```

This declaration sits on the `type: "custom"` entry in the `tools` array of `client.beta.agents.create()`, under the field `input_schema`.